A support team that talks in Microsoft Teams will find it listed as the other option in Anthropic's Customer Support plugin, published in the knowledge-work-plugins GitHub repository. A team on Slack is using the product whose server the plugin includes. Both products sit in the same connector category, chat. Wherever a plugin file needs to refer to the tool the user has connected for that category, it uses the placeholder `~~chat`.